`model`, `system` and `tools` do not belong at the top level of a `sessions.create()` call in Claude Managed Agents (beta). They are fields of `agents.create()`, which also takes `mcp_servers` and `skills` and saves all five as the agent's persisted configuration. A session references that agent. When one session needs a different model, system prompt or tool set, the route is to override the agent configuration for that session.